Keeping a file-writing tool inside the project

A tool that writes files for Claude needs two separate checks in Python code that uses the Claude API. One confirms that the input fits the tool's schema. The other confirms that the destination lies within a chosen project root, such as the directory defined below. Passing the first check does not imply passing the second, since the location comes from the model and cannot be trusted. The value to confine ahead of any write is the `path` in the tool input.

```python
from pathlib import Path

ROOT = Path.cwd().resolve()
```